To learn about tool functions and JSON Schema for tools, then how to handle a tool use response, run the function, send tool results and hold multi-turn conversations with tools, a developer can follow a sequence of Claude Academy lessons. The same sequence goes on to adding multiple tools, batch tool use, structured data with tools, flexible tool extraction and the text editor tool. These lessons form the tool use module of the course "Claude with Amazon Bedrock".